Sharing history with another Anthropic organization, even one since deleted, can make an Enterprise Frontier Safeguards (beta) storage test fail. So can picking an Amazon S3 bucket name that a different AWS account already uses. An AWS account previously used by another organization needn't be replaced. Confirm that what you deployed was the file the Claude Console's **Connect storage** dialog gave you for this bucket, and retest. You can recognize this case by a single failed **Test setup** check whose message opens with "Another organization's External Storage".